`medium` and `max` are two values of the Claude API effort parameter, which sits in `output_config` and governs thoroughness versus token efficiency. `medium` is often a favorable balance between the two. `max` is meant for cases where correctness matters more than cost.

```
output_config: {effort: "medium"}
output_config: {effort: "max"}
```